**Recovering from "invalid audience" in GitHub Actions**

To get an MCP Registry publish job past an "invalid audience" failure, move it to a release of `mcp-publisher` that is compatible with the registry deployment and run the workflow again. The error appears because the current binary of this publishing tool is too old. In the example workflow, the download URL is built from one pinned value:

```bash
base_url="https://github.com/modelcontextprotocol/registry/releases/download/${MCP_PUBLISHER_VERSION}"
```

The setting to change is therefore `MCP_PUBLISHER_VERSION`. Give it the intended release tag and avoid `releases/latest`, which is a mutable URL. The MCP Registry has preview status for now.